**Q: Daffy MCP charity lookup: EIN only, right?**

An EIN is only one of the ways in. Daffy MCP, the Claude marketplace plugin for Daffy's donor-advised fund, lets you search 1.5M+ US nonprofits by name or by cause, and it also lets you look up one particular charity by its EIN, the organization's identification number. For a charity you find, you can get its mission, location, website and Daffy profile. Someone with a cause in mind but no organization picked out can therefore start from the cause. The plugin's tools include `search_charities` and `get_charity`.